A contributor with an idea for letting Model Context Protocol (MCP) clients learn about a server's tools and resources only when needed should not take it to the Core Primitives Working Group, whose scope excludes that subject. Both efforts share the Improved Primitives priority area of the roadmap, but this one is called progressive discovery and belongs to the Progressive Disclosure WG, a related working group.